**Q: The Claude Code extension in my JetBrains IDE runs on my own laptop, so it must count as local mode and be under our BAA. Am I missing something?**

You are, and the same applies to the VS Code extension. In a Claude Enterprise organization with the HIPAA configuration applied, the Claude Code extensions for VS Code and JetBrains are available, and their sessions do get the HIPAA configuration. They still aren't covered under the Business Associate Agreement (BAA).

The reason is the definition of Claude Code (local mode), which includes only the terminal and the Code tab of Claude Desktop. An extension running on your computer falls outside it. You can keep using the extension, but keep protected health information (PHI) out of those sessions.